An on-call engineer is paged because the shop's morning summary job failed. Before digging through logs, he wants to know whether the job could not authenticate or whether something else broke.

The exit status of `run_morning_digest.py`, the unattended digest script in Anthropic's commerce-agents repository, separates the two cases. Exit status 2 means that no credential worked. Exit status 1 means any other failure.

If he sees 2, the place to look is the job's environment. The script runs on the Messages API runtime, `merchant_agent_runtime`, and that runtime's default client reads its credential from `ANTHROPIC_API_KEY` or `ANTHROPIC_AUTH_TOKEN`. He checks that one of those two variables reaches the job and holds a working value. If he sees 1, the failure is something other than having no working credential, and he investigates the rest of the run.